Luis is on call this month for an online bookshop whose clusters run on Ankra. He wants some platform notices to page him and the rest to land in a team chat channel.

For this, the Ankra plugin for Claude has the `ankra-alerts-webhooks` skill. It routes Ankra's platform notifications to Slack, Microsoft Teams, Discord, PagerDuty or a custom webhook.

The setup has two parts. The first is creating destinations, the places where notifications arrive, which are either webhook URLs or bot channels. The second is creating routing rules, which filter notifications, for example by kind. Luis would need one destination for PagerDuty and another for the team's Slack channel, plus routing rules that send each kind of notification to the destination he picks for it.